**Q: How do the ELA worksheets in `k12-lesson-differentiation` keep task wording identical across tiers? And do I add answer boxes myself?**

Each task is pulled from shared content with a block like this, followed by a workspace block:

```json
{"type": "from_shared", "key": "tN", "label": "N"}
```

Here N is the task number. Task text is identical on all three tiers and never re-typed. The `k12-lesson-differentiation` skill says not to add answer boxes for tasks, because writing space after each task is automatic.

Vocabulary comes from `from_shared: vocabulary`, and the renderer formats the term–meaning pairs itself, so a pipe-character table is never typed into a `text` field. Tier-only add-ons, such as the Above tier's "Go further" extension, get their own headed sections.